`write:members` and `read:members` are the two scopes to put on the Enterprise Admin API key that a Claude Enterprise organization keeps ready for a lost or stolen device. Create it before an incident, for use with the beta sign-out endpoint. If no key exists yet, an owner can choose **Sign out everywhere** on the Members page of claude.ai organization settings. Owners cannot apply that action to their own account; they sign out their own sessions from their account settings in claude.ai.